A Python loop that runs Claude's slow tool calls in the background must match each job to its call and be able to say which job failed or was stopped. Two dicts keyed by `tool_use_id` handle this in an async tool loop for the Messages API. One, `packages`, remembers an identifying input such as the package name. The other, `running`, stores futures through `running[tool_use_id] = executor.submit(run_tests, package)`, where `run_tests` is the slow function and `executor` is a `futures.ThreadPoolExecutor()`.